**"tool_use ids were found without tool_result blocks immediately after": the ordering it enforces**

"tool_use ids were found without tool_result blocks immediately after" is a Claude API error that should send you to inspect how your tool results are formatted. The underlying requirement is that the user message carrying `tool_result` blocks sits directly after the assistant message holding the matching `tool_use` blocks, with no message between the two. Async tools relax this partly: only a call's first `tool_result` must be adjacent, while subsequent blocks for that call belong in later messages.